A union representative for public employees is preparing for a meeting about AI at work. He wants an example of how adoption has been described publicly in a state government setting, especially on whether it is meant to replace staff.

Anthropic's Claude for government page carries a testimonial about California, with no speaker named. It begins: "We're about using [Anthropic] technology the California way: responsibly, transparently, and in service of people." It then addresses his question directly: "AI should not replace the human work of government; it should help our workers move faster, solve problems more effectively, and deliver better results for Californians."

If he cites the quotation, he should describe it as an unnamed testimonial that Anthropic published.